A supplier that stops replying has not declined, and its quiet is never grounds for closing the event. Likewise, a buyer who says "pick the cheapest," "go ahead" or "use your judgement" before seeing the comparison of bids has not selected anyone, because those phrases only move the work along. Claude for Manufacturing labels such phrases generic continuation. Both rules apply to its `supplier-quote-request` skill and are stated in the plugin's shared `approval-gates.md` file.